**Questions about unexpected behavior in Claude Code on Amazon Bedrock**

*I set `ANTHROPIC_BEDROCK_SERVICE_TIER`, but it seems to change nothing. Why?*

Check which route your requests take. The variable selects an Amazon Bedrock service tier, a trade-off of cost against latency, and Claude Code transmits it in the `X-Amzn-Bedrock-Service-Tier` header. That header goes on every Invoke API request from a session that has the variable, apart from Claude Code's model access checks. Two routes are unaffected by the setting: requests to the Mantle endpoint (Bedrock's endpoint with the native Anthropic API shape) and requests through a Claude apps gateway. Running `/status` shows `Amazon Bedrock (Mantle)` on the provider line when Mantle is active.

*A reply stopped in the middle and ended with a message I didn't expect. What happened?*

If your deployment uses an Amazon Bedrock Guardrail for content filtering, it may have blocked the response partway through. In that case Claude Code keeps the text streamed up to that point, and the reply closes with the blocked-response message configured on the guardrail.

*A colleague has a 1M token context window on Opus 4.7 and I have 200K, and we both use the Invoke API. What differs?*

Compare your Claude Code versions. Before v2.1.287, Opus 4.7 and later and the Fable models defaulted to a 200K window on the Invoke API, and a `[1m]` suffix was the way to reach the 1M window there. From v2.1.287, those models run with the 1M window by default.